**Q: Am I right that the Common Room roi-attribution skill wants my definitions settled before it gives me any pipeline numbers?**

Yes. The skill's position is that every customer defines "pipeline", "won" and "touched by Common Room" differently. For that reason it treats the definitions themselves as the deliverable.

It gives Claude two instructions on this point. One is to agree the definitions with you before computing anything. The other is to repeat them with every number, so a pipeline or closed won figure comes with the meaning of the terms behind it. The items to agree include stages, opportunity types, amount, match rule and timing.